A consultancy installs the same help-desk product, built on self-hosted Claude Managed Agents, for customers on three different clouds. Its engineer is writing a configuration template and needs to know how to tell the server where each customer's secrets are kept.

After `secret_store.type` picks the secret manager for vault credentials, each cloud store needs one setting of its own. That setting is required for its store and applies to no other.

| Type | Setting | Environment variable | Value |
| --- | --- | --- | --- |
| `aws_secrets_manager` | `secret_store.region` | `CMA_SECRET_STORE__REGION` | AWS Region holding the secrets |
| `gcp_secret_manager` | `secret_store.project` | `CMA_SECRET_STORE__PROJECT` | Google Cloud project ID |
| `azure_key_vault` | `secret_store.vault_url` | `CMA_SECRET_STORE__VAULT_URL` | Key vault URL, such as `https://my-vault.vault.azure.net` |

The Google Cloud variant of the template, including the name prefix that every type requires, looks like this:

```yaml
secret_store:
  type: gcp_secret_manager
  prefix: helpdesk-
  project: customer-project-id
```